Each spring, a birdwatching app has Claude look up recent sightings online and then run a script that averages arrival dates. The developer's budget sheet has a line for sandbox charges on those requests. That line can go if the request includes `web_search_20260209`, `web_fetch_20260209` or a later version of either tool. With one of them present, the Claude API charges nothing for the code execution tool in that request beyond standard token costs. The exemption covers the code behind dynamic filtering, where Claude trims web results in the sandbox before they reach the context window, and it also covers code that Claude runs directly, such as the averaging script. The app's other feature, which analyzes a member's own sighting list with neither web tool in the request, is billed at standard code execution pricing.